The Meeting Dashboard Integration, an Express example in the Zoom plugin for Claude (`anthropics/knowledge-work-plugins`), listens on port 3000 and serves three endpoints. `GET /api/meetings/:id` fetches a meeting and begins tracking it, using the `zoom-rest-api` skill. `GET /api/meetings/:id/status` reports the meeting's status. `POST /webhooks/zoom` is the webhook receiver, which belongs to the `webhooks` skill. The server prints this list when it starts.

```javascript
app.listen(3000, () => {
  console.log('Server running on port 3000');
  console.log('');
  console.log('Endpoints:');
  console.log('  GET  /api/meetings/:id        - Fetch & track meeting (zoom-rest-api)');
  console.log('  GET  /api/meetings/:id/status - Get meeting status');
  console.log('  POST /webhooks/zoom           - Webhook receiver (webhooks)');
});
```